**`CLAUDE_CODE_AUTO_MODE_SERVER`**

`CLAUDE_CODE_AUTO_MODE_SERVER` set to `0` no longer holds back Auto mode review requests once Claude Code's built-in safety check ends on February 16, 2027. From then on, Claude Desktop on 3P sessions ask the model provider for the review even with that value. Administrators who count on the variable to keep Code sessions from sending session details to the provider should turn off **Allow Auto mode** (`autoModeEnabled`) before the check ends.